"Then let's skip Haiku 5.5 and pick a model that counts the old way," suggests a product manager at a job-board company. Their résumé-skills extractor runs on Claude Haiku 4.5, and a trial on Claude Haiku 5.5 counted the same résumés as more tokens. The alternative on the table is a Claude 4.7 or later model.

That swap would not avoid the increase. It comes from the tokenizer, the component that turns text into countable tokens, and Claude Haiku 5.5 shares its newer tokenizer with Claude 4.7 and later models. Every model that uses it produces approximately 30 percent more tokens from the same input text than Claude Haiku 4.5 does, with the exact increase depending on the content.

Token count relative to Claude Haiku 4.5 therefore does not separate these candidates. The team has to recount its résumé prompts and update its estimates either way.